**Q: I'm the Owner on our Claude Enterprise plan. Where exactly do I click to add seats?**

Sign in with your Owner or Primary Owner account, then follow these steps:

1. Open Organization settings > Organization and access.
2. Under **Total seats**, click "Manage."
3. Choose "Add or change seats."
4. Type in how many seats you want to add.
5. Check your changes and the prorated charge.
6. Click "Confirm & purchase" to complete the order.

You can do this at any time during your annual term. The new seats are prorated for the rest of the billing cycle and charged right away, so look over the amount in step 5 before confirming.